**Fix the identity provider's email attribute** is a tenant-level Readiness check in the Claude for Government tenant admin portal. It indicates that sign-in attempts were refused because the tenant's identity provider didn't send an email address. The tenant administrator can clear it in either of two places: in the identity provider's own sign-in configuration, or under **Attribute mapping**.